For `grant_required`, the fix runs through the Anthropic account team. The error can come back when a platform that offers Enterprise Frontier Safeguards (EFS) on Claude Platform registers a customer's bucket with that customer's user profile ID. One workaround is ruled out: the platform must not retry the registration with the user profile ID left off.